`programs.efs.status` is the status value inside the Enterprise Frontier Safeguards (EFS) entry of a customer's user profile, and C# and Go expose it as `Programs.Efs.Status`. When a platform that offers EFS reads `rejected` in this field, its response is to move that customer's traffic off EFS. The exception is a customer who gets zero data retention (ZDR) instead of EFS, for whom the rules for stopping ZDR apply.